**Q: How did Delivery Hero's early AI coding tool pilots go?**

They produced promising results but were difficult to build on. Starting in mid-2024, Delivery Hero entered an experimentation phase in which different teams were allowed to pilot different AI solutions. The Claude case study on Delivery Hero says the results were promising across the board, yet the decentralized approach made it hard to measure success consistently or to push for adoption at scale. Doubts also lingered internally. Many engineers in Delivery Hero's platform organization remained skeptical about the competitive edge of agentic engineering, meaning software work carried out by AI agents, until late 2025, when a new generation of models arrived and changed what was possible.